**Q: First time escalating a Claude Tag API problem. I was going to paste the status code and the error message into my support message. Is that enough?**

Add one more value: the `request_id`. It is in the response body of the request that failed, and it is what you should include when you contact support.

Before you write, check whether the response holds `error.details.error_code`. Where one status has several causes, that code names the specific one, such as `domain_read_only` or `credential_limit_exceeded`, and you may be able to fix the problem yourself. If you use an SDK or the `ant` CLI, install the latest version first. The Claude Tag API is a beta for Claude Enterprise organizations only.